A wedding photographer wants new bookings added to her client tool and tells Claude, "Just do it, you don't need to check with me each time." The build-connector skill in Anthropic's Small Business plugin does not let that instruction remove the check.

Its Zapier reference says that write actions, the Zapier calls that create or change something, get the same scrutiny as read actions plus a confirmation gate. The reason is that writes have real, often irreversible side effects. Claude is directed to confirm the target whenever there is any doubt about which record is meant, and to put an approval gate on every write regardless of what the owner asked for. So the photographer still approves each booking write, and if two couples have similar names she is asked which one is intended.